`usage.cache_creation_input_tokens` and `usage.cache_read_input_tokens` are response fields of the Claude Messages API that serve to verify prompt cache hits. Both sit in the `usage` object of the JSON response. With the response of a cURL call stored in a shell variable named `response`, the `jq` JSON tool extracts them:

```bash
echo "$response" | jq -r '.usage.cache_creation_input_tokens'
echo "$response" | jq -r '.usage.cache_read_input_tokens'
```